**Finding the policy that blocks Claude Desktop's virtual machine**

To fix a missing service logon right for Claude Desktop on Windows, first identify the Group Policy Object that defines **Log on as a service** for the device. An HTML report generated from an elevated Command Prompt gives that answer, and the tool that produces it is `gpresult`. On an Arm64 device, `/h` works only with the `SysWOW64` copy, so call that one and find the report in `%USERPROFILE%`:

```
%windir%\SysWOW64\gpresult.exe /scope computer /h "%USERPROFILE%\gpresult.html"
```

On other devices, this command leaves `gpresult.html` in the current folder:

```
gpresult /scope computer /h gpresult.html
```